Set RBAC Group Claude Code Managed Settings is the Claude API beta endpoint that creates or replaces an RBAC Group's Claude Code managed settings. It is a POST request, and the `rbac_group_id` path parameter names the group whose settings are being written. Creating and replacing both use this same method and path.

```
POST /v1/organizations/claude_code/managed_settings/rbac_groups/{rbac_group_id}
```